**Where the API won't retry a refusal for you**

Getting a second attempt after Claude refuses is your code's job in two settings: inside a batch, and on Microsoft Foundry. In a batch, you retry the refused requests separately. On Microsoft Foundry, you use client-side fallback or a retry of your own. The reason is the same for both: they answer the `fallbacks` parameter, which drives the server-side fallback beta, with a 400 `invalid_request_error`.